**Q: Claude apps gateway admin. How does a Claude Code session say which billing group it belongs to?**

It uses the `attributionProject` setting. Claude Code 2.1.327 added support for naming a session's billing group with that setting. The support is for Claude apps gateways that set `admin.billing_group_tag`, so two names are involved. On the gateway side, `admin.billing_group_tag` is the condition for the feature. On the Claude Code side, `attributionProject` carries the name of the session's billing group. Before relying on `attributionProject`, confirm that your gateway sets `admin.billing_group_tag` and that the session runs version 2.1.327 or later.